A teacher of a college motion design course is preparing a handout on a Claude plugin her students might try. A flat alphabetical list of tool names is hard to absorb, so she wants to sort them by what each name refers to.

The Stewdio plugin for Claude, which creates motion graphics, brand assets and animations, has tools that sort into four groups. For assets there are `create_assets`, `list_assets`, `rename_asset` and `delete_asset`. Files are covered by `create_file`, `list_files`, `rename_file` and `delete_file`. The XML group holds `read_xml`, `write_xml` and `edit_xml`. Comments have `create_comment`, `list_comment_threads` and `resolve_comment_thread`. Those groups account for 14 of Stewdio's 18 tools; the remaining four are `capture`, `open_stewdio`, `read_documentation` and `send_feedback`.